**What's planned next for Claude for Healthcare, and how do new pieces get in?**

According to the README of Anthropic's Claude for Healthcare plugin, components land in the plugin as they pass internal evals, meaning internal evaluations. The README named three components as coming next: appeal letters, coding validation and denial-backlog triage. It presented them as upcoming, separate from the eight skills in its table, such as `prior-auth`, `icd10-cm` and `fraud-detection`. Passing internal evals does not change the plugin's status: the README still marks everything in it as experimental, under active development and not validated for clinical use.